**Q: A PR in our repo adds `managed-agents-2026-04-01` to our Messages API calls "for domain filtering." Should I approve that part?**

That header isn't listed as a requirement for those calls. For web domain restrictions, meaning `allowed_domains` or `blocked_domains` on Claude's `web_search` and `web_fetch` tools, the Messages API has Available status and no required beta header listed. You set the fields on the tool in the request.

The `managed-agents-2026-04-01` beta header belongs to Managed Agents, where the feature is in Beta. It is required when you set domain lists on the `web_search` and `web_fetch` entries of an agent toolset. Ask the author which API the code calls: Managed Agents needs the header, while Messages API domain filtering doesn't list one.